**Q: I tried `{"role": "tool", "content": result}` to return my function's output to Claude, out of habit. What does the message really look like?**

A: With client-side tool use on the Claude API, the output travels in a message whose role is `"user"`. Its `content` is a list that holds a block of type `"tool_result"`. Anthropic's customer support agent guide builds it this way in Python:

```python
tool_use_id = tool_use.id

self.session_state.messages.append(
    {
        "role": "user",
        "content": [
            {
                "type": "tool_result",
                "tool_use_id": tool_use_id,
                "content": f"{result}",
            }
        ],
    }
)
```

Here `tool_use` is the block in Claude's response that requested the tool, and `result` is what your code produced, formatted as a string. Copy `tool_use_id` from that block's `id`. The guide appends this message directly after the assistant message that contains Claude's tool request.